`src/oauth.ts` and `src/main.ts` are two source files of the Linear × Claude Managed Agents quickstart in anthropics/claude-quickstarts. The first implements Linear OAuth, using `actor=app` and a single-use `state`, and it also contains the token store. The second, `src/main.ts`, holds the Bun server and the routes that the server exposes.